A freelance developer learns best by watching things get built. A client has asked him for an AI system that handles tasks on its behalf, and has also asked how he will prove that it performs well enough before launch.

Both concerns appear in the learning goals of "Building with Claude in Europe: Agent Fundamentals", an on-demand webinar from Anthropic and Mesh-AI. It teaches the technical fundamentals of agent development through hands-on demos, which suits someone who prefers to see the work done. For the client's question, it offers practical approaches for assessing agentic capabilities and ensuring that agents meet performance benchmarks. A further topic is how to use Claude Agents in production, the stage that follows building and testing. Adriaan Engelbrecht of Anthropic's Applied AI and Mesh-AI CTO Steve Bryen are the featured speakers.